**I've built up projects, connectors and skills, plus a pile of Cowork tasks. My understanding is that it all comes along automatically when Cowork and chat merge. Correct?**

That is correct. Anthropic's changelog entry on making Claude Cowork and chat one Claude lists five things that carry over: your chats, Cowork tasks, projects, connectors, and skills. The entry also says "there's nothing to turn on," which means you do not have to enable a setting to get the unified Claude. When the rollout reaches your account, your existing material stays with you, and Cowork's capabilities become usable from any conversation.